**Next quarter we launch a product line, which means ticket types our Claude-based router has never been asked to sort. How many sample tickets should it take before routing is good again?**

Aim for 50–100 sample tickets. The criterion is adaptation speed, which measures how quickly Claude adapts to new categories or to changing ticket patterns.

To test it, introduce the new ticket types and measure how long the model takes to reach satisfactory accuracy on those categories. More than 90 percent is an example of a satisfactory level. The accuracy that counts here is accuracy on the new categories, so score those tickets as their own group.